**Briefing: drift risks in the Zoom Phone call handling API**

*Where this guidance comes from.* The anthropics/knowledge-work-plugins GitHub repository includes the Zoom Plugin, a partner-built plugin that helps Claude plan, build and debug Zoom integrations. Among the references in its phone skill is `call-handling-patterns.md`, a file on Zoom Phone call handling API patterns. It closes with a short list headed "Drift watchpoints", which covers places where an integration, the docs and the API can fall out of step.

*First watchpoint: values can change.* The file states, "Enum/action values may evolve." This is worded as a possibility. The file does not say which values will change or when.

*Second watchpoint: names already disagree.* According to the same list, routing field names differ between sections of the docs and old implementations. This one is stated in the present tense as an existing condition, so a developer who copies a routing field name from older code may find that it does not match the name in a given docs section.

*The recommended control.* The third item on the list is an instruction: keep a server-side validator that rejects malformed call-handling payloads before the API call. Two details define the advice. The validator belongs on the server, and it acts ahead of the request, so a badly formed payload is stopped before it goes out to Zoom Phone.